# Three literature searches compared: Phases 2, 3 and 4 of Skill 9

The complete workflow of the scientific-problem-selection skill (Skill 9, in the Bio-Research plugin of Anthropic's knowledge-work-plugins repository) schedules searches at numbered steps that it calls Literature Integration Points. The first three serve different purposes.

| | Point 1 | Point 2 | Point 3 |
|---|---|---|---|
| Phase | 2, Ideation | 3, Risk Analysis | 4, Impact Assessment |
| Skill | Skill 1 | Skill 2 | Skill 3 |
| Looks for | Precedents and adjacent work | Technical precedents, biological evidence, benchmarks | High-impact exemplars in the field |

**Point 1** is a PubMed search. Besides finding precedents and adjacent work, it assesses how general the problem is, identifies methodological advances and determines the level of competition. Phase 2 then ends by asking whether the user has a clear, specific idea that excites them; a user without one iterates on the intuition pumps that the phase uses for ideation.

**Point 2** supports the risk analysis. It asks whether the method has worked before, what is known biologically about the system, and which benchmarks exist, such as success rates and effect sizes. It also assesses whether the timeline is realistic.

**Point 3** turns to impact. The user identifies high-impact exemplars, analyzes their framing and evaluation, benchmarks the project's potential impact and learns what the field expects. This reading accompanies the rest of Phase 4, which lasts about 2-3 days. In that phase the user categorizes the project type, selects an appropriate optimization function, scores the project on both of its axes, compares it to benchmarks, articulates value system alignment and develops a communication strategy for different audiences. The result is a 2-page Impact Assessment Document.